Per-install connect tokens are the best practice when one Claude Enterprise MCP tunnel runs on several clusters or hosts. An install is one deployment of the tunnel stack, such as a Helm release in a cluster or a Docker Compose deployment on a host. When every install holds a connect token that no other install uses, an Owner can revoke one install's token on the tunnel's page and the other installs stay connected. For example, a tunnel served from two clusters gets two connect tokens, one for each cluster.